**Q: I figured civil procedure is the same everywhere on the bar since it's all federal rules. Did I get that right?**

That is mistaken for exams that test state procedure. The `bar-prep-questions` skill, in the Law Student plugin of Anthropic's claude-for-legal repository, lists civil procedure as a common area where the Federal Rules of Civil Procedure (FRCP) and state rules diverge.

California is its illustration. The skill cites three differences under the California Code of Civil Procedure: 170.6 peremptory challenges, demurrers versus 12(b)(6) motions, and a different discovery scope. Questions about federal courts and the FRCP still take the majority or Uniform Bar Exam (UBE) rule as the correct answer.